# Cloud code review in Claude Code needs a claude.ai account

A Claude Code user who is not signed in to claude.ai can still see the cloud review offered, accompanied by a note that a claude.ai account is required for it. This behavior dates from June 10, 2026, when Claude Code 2.1.172 kept the choice on display for signed-out users. The choice in question is the `ultra` option of the `/code-review` command.